**Stream parser waits forever for deltas on a `fallback` block**

*Server-side fallback beta. What events should I expect?*

No deltas will come. With server-side fallback on the Claude API (beta header `server-side-fallback-2026-07-01`), the `fallback` block that marks a handover between models is only a `content_block_start` followed by a `content_block_stop`.

The retry runs on the stream you already have open, and whatever you've received so far stands; nothing is withdrawn.

If the requested model refuses before producing any output, three things hold. The first event is held until the fallback attempt starts. `message_start` names the fallback model rather than the one you asked for. The `fallback` block then arrives ahead of the answer.